**Worked Example: From a Quick Question to a Lawyer's Decision**

Suppose a product manager works at a company that has set up the Product Counsel Plugin from Anthropic's claude-for-legal repository, but has not connected a research tool. The manager wants to test a pricing page and types:

```
/product-legal:is-this-a-problem "Can we A/B test the pricing page?"
```

The command returns a same-minute answer calibrated to the company's risk table, which records what this company blocks and what it waves through. No lawyer has to type the question, since the command is designed for product managers to self-serve. If the question calls for a real review, the command routes it there.

Assume it does, and that a launch review still leaves one issue unresolved. Product counsel can then use the feature-risk-assessment skill, which is a deep dive on one issue for cases where launch review isn't enough. The plugin's README treats this as the exception. It says the skill is for the 10% of launches that need depth, that most don't, and that users should not generate paperwork.

Since no research tool is connected, every citation in the deliverable carries the tag `[verify]`, and the reviewer note above it records that sources weren't verified. The skill still works. Connecting CourtListener first, as the README advises, would have shifted verification work away from counsel.

What counsel receives is, in the README's terms, a draft for attorney review and not a legal conclusion. Citations are tagged by source and privilege markers are applied conservatively. A consequential action such as filing, sending or executing requires explicit confirmation. The lawyer reviews, verifies and decides.